**I set `allowed_tools=["mcp__*"]` to approve all my MCP tools and it seems to do nothing. Bug?**

That's the intended behavior. In the Claude Agent SDK, an allow rule may contain a tool-name glob only after a literal `mcp__<server>__` prefix, and the prefix must name one server you configured. Entries such as `allowed_tools=["mcp__*"]` or `allowed_tools=["*"]` name no server, so they are ignored and auto-approve nothing.

Write an entry per server:

```python
allowed_tools=["mcp__puppeteer__*", "mcp__github__get_*"]
```

The first entry matches every tool from the `puppeteer` server. The second matches only the `get_` tools from the `github` server.